A security reviewer, Leila, is asked to sign off on a set of Claude Code slash commands. She has read their permission lists, but she wants to see for herself that a command is stopped when it tries something outside its list.

For this, the command-development skill in the plugin-dev plugin (anthropics/claude-plugins-official) describes a deliberate negative test in its testing-strategies reference. The sample command allows only `Bash(echo:*)` in its `allowed-tools` frontmatter, yet its body calls `ls -la /` through the inline !` bash syntax:

```bash
cat > .claude/commands/test-forbidden.md << 'EOF'
---
description: Test forbidden command
allowed-tools: Bash(echo:*)
---

Trying forbidden: !`ls -la /`
EOF
```

Leila runs `/test-forbidden`. Because `ls` is not among the allowed tools, the call should fail or be blocked, and she verifies that she gets a permission-denied or other appropriate error.